Months ago, Fatima built her Model Context Protocol (MCP) client around the official add-ons for apps and authentication. Hearing that a formal framework for add-ons was accepted, she wonders whether their way of announcing support was replaced.

SEP-2133 (Final, created 2025-01-21), which defines MCP extensions, stated that its design is consistent with the existing official extensions ext-apps and ext-auth. Both already used its patterns for capability negotiation and extension identifiers. An identifier has the form `{vendor-prefix}/{extension-name}`, and a client advertises support in the `extensions` map of the capabilities in its `initialize` request:

```json
"capabilities": {
  "extensions": {
    "io.modelcontextprotocol/ui": {
      "mimeTypes": ["text/html;profile=mcp-app"]
    }
  }
}
```

Servers do the same in the `initialize` response. Fatima can treat this as the pattern those extensions already followed. SEP-2133 does not reflect changes made after finalization, so the current specification is the authority on present requirements.